"I put that site on the deny list, so why did Claude just summarize a page from it?" asks Amara, a developer who maintains her team's Claude Code configuration. A `curl` to the same site from a sandboxed shell command was stopped, which makes the result look inconsistent.

She had listed the host only in `deniedDomains` in Claude Code's sandbox settings. The sandbox lists apply to sandboxed shell commands. WebFetch, Claude's tool for fetching web content, can still reach a host listed there whenever the self-hosted Agent Proxy in front of her sessions allows that host.

The fix belongs at the proxy. Amara asks its administrator to block the host with a request hook, or to confirm that no Claude Tag bundle and no directly added connector or domain allows it, wildcards included, while runners remain under the runner egress rule. Another option is turning WebFetch off altogether through `permissions.deny` in managed settings.